# Worked example: resetting a Slack channel to inherited Claude Tag settings

An administrator at a Claude Enterprise organization wants a channel to drop its customizations and follow its workspace again, using the Claude Tag API (beta) from Python. The channel stores four things: instructions, `enabled` set to `false`, a guest policy of `restrict`, and a reply mode.

Sending an update without those fields would do nothing, since omitted settings keep their values. Clearing means sending `null`, so each setting needs its own decision.

**Instructions.** These are cleared with `None`:

```python
import anthropic

client = anthropic.Anthropic()

channel = client.beta.organization.claude_tag.slack_channels.update(
    "slch_011CZkZmRt4vNq8sHbYw2KdX",
    settings={"instructions": None},
)

print(channel.settings.instructions)
```

The response reports the channel's stored settings and omits inherited ones, so it carries no instructions. The inherited instructions alone now apply.

**`enabled`.** The stored `false` keeps Claude off in this channel. Removing it hands the choice to the inherited value, which can turn Claude on. The administrator checks that outcome before clearing it.

**Guest policy.** This setting controls what Claude does while a Slack guest is present, and `restrict` keeps it from answering. Once `restrict` is cleared, Claude may be able to answer with a guest in the channel.

**Reply mode.** The reply mode defines how Claude takes part in a channel, and a request that clears a stored one gets a `400`. The administrator leaves it out. The same status would result from clearing an environment that is a restricted runner pool, which an organization owner picks in claude.ai and only some members may use.